**Q: I'm trying Agent Skills from C# for the first time. Which classes do I need, and how do I get the generated file onto my side afterward?**

Agent Skills run on the non-beta `client.Messages` path in the Claude C# SDK. Two types set up the request. The first is `ContainerParams`, where you list the skills with `Skills = [new SkillParams { ... }]`. The second is the code execution tool, `CodeExecutionTool20260521`.

Retrieving the output is a Files API job with two steps. Call `client.Files.Download(fileId)` with the id of the output file, then call `ReadAsStream()` on the response that the download returns. The request types come from `Anthropic.Models.Messages`, and the Files API types come from `Anthropic.Models.Files`.